# How to raise effort for one turn without losing the prompt cache (Claude API, Python)

Effort controls how many tokens a Claude model spends on thinking, text and tool calls. A conversation that is mostly routine can run at `low` and switch to `high` when a hard request arrives. Editing the top-level `output_config.effort` partway through invalidates cached messages, so the 5.5 models offer a per-message form, which is in beta.

1. Send the beta name `mid-conversation-output-config-2026-07-01` in `betas` on every request.
2. Set the top-level effort to `low` and leave it there for the whole conversation.
3. Just before the user message that needs more care, append a system message with empty content and the new level.

```python
EFFORT_BETA = "mid-conversation-output-config-2026-07-01"
extra = {"betas": [EFFORT_BETA], "output_config": {"effort": "low"}}  # same on every request

# a hard request comes in
history.append({"role": "system", "content": [], "output_config": {"effort": "high"}})
history.append({"role": "user", "content": hard_request})
```

Here `history` is your message list and `extra` holds the parameters you pass with each request.

Check your thinking setting first. With adaptive thinking, where the model decides how much to think, every 5.5 model accepts the per-message form. It does not work on Haiku 5.5 with `thinking: {"type": "disabled"}` or on Sonnet 5.5 with `thinking: {"type": "between_tools"}`.

The Claude Cookbook's latency test, published November 2, 2026, applied this pattern to Opus 5.5 deciding four claims in one conversation, of which only the last was hard. High effort throughout took 17.3s in total. Low effort on the first three claims, followed by a message raising effort for the fourth, took 13.0s, which was 4.3 seconds sooner. The first three claims accounted for 3.3 seconds of savings, and both versions got 20/20 decisions right.